Access Transparency events can show up on the Claude Compliance API Activity Feed late or out of order, and the feed's delivery time is 2 business days. To avoid missing them, Anthropic's verifier for the transparency log (beta) does not resume exactly where it stopped. Each `axt-verify run` steps back 7 days by `created_at` from the newest event its predecessor read, a span longer than the delivery time. If a different duration suits you, set it with the `--overlap` flag.